**What about events that arrive while the history is loading?**

Dispatchers at a heating-repair company follow a Claude Managed Agents session that plans technician routes. After a disconnect, their Go service reads everything that already happened and only then subscribes to new events, and the developer worries about whatever the agent emits in between.

Swap the order. On a mid-session reconnect with the Go SDK, call `StreamEvents` first. The open stream buffers live events while `ListAutoPaging` pages through the past ones.

```go
stream := client.Beta.Sessions.Events.StreamEvents(ctx, session.ID, anthropic.BetaSessionEventStreamParams{})
defer stream.Close()

seenEventIDs := map[string]struct{}{}
history := client.Beta.Sessions.Events.ListAutoPaging(ctx, session.ID, anthropic.BetaSessionEventListParams{})
for history.Next() {
    seenEventIDs[history.Current().ID] = struct{}{}
}
if err := history.Err(); err != nil {
    panic(err)
}

for stream.Next() {
    // skip IDs in seenEventIDs, handle the rest
}
```

Reading from the stream with `stream.Next()` starts only once the listing has finished, and the collected IDs filter out repeats.